An agent configuration in Claude Managed Agents (beta) fixes the set of tools available to that agent. The developer specifies the tools there, for example by including the built-in toolset `agent_toolset_20260401` when creating the agent. From then on Claude can use the available built-in tools autonomously within a session, such as `read` to open a sandbox file or `bash` to run a command. Availability is the developer's choice, expressed in the configuration, and the use of those tools during the session is left to Claude.